**Letting Vault Agent handle the login**

Suppose your HashiCorp Vault authenticates clients through something other than AppRole or Kubernetes. A self-hosted Claude Managed Agents server can still use it: run Vault Agent next to the server, have the agent save its token to a file, and give that path as `token_file` in the `secret_store` block.

```yaml
secret_store:
  type: hashicorp_vault
  address: https://vault.internal:8200
  prefix: cma-server/prod/
  token_file: /run/vault/token
```

If AppRole is available and the server runs on a host, in Docker Compose or from the server Helm chart, the method to set is `approle` instead.